The `initiate` command is part of the equity-research vertical plugin in Claude for Financial Services, Anthropic's GitHub repository anthropics/financial-services. Its definition lives at `plugins/vertical-plugins/equity-research/commands/initiate.md`, and the file's frontmatter states what the command is for:

```yaml
description: Create an initiating coverage report
```

Vertical plugins in this repository bundle skills, slash commands and data connectors by financial-services vertical, and `initiate` is one of the commands bundled for equity research. The repository states that its outputs are drafts for review by a qualified professional and are not investment advice.